"What is on its way out, and by when?" has one canonical answer for Model Context Protocol implementers, and finding it does not require reading each revision's changelog. One page gathers all features that are Deprecated right now and shows, for each, the SEP that deprecated it, the revision where that state began, how to migrate, and the earliest removal. That page is the deprecated registry at `docs/specification/draft/deprecated.mdx`, established by SEP-2596, which was created on 2026-04-17 and has Final status.